**Q: Curious how this works: task commands in Claude Desktop on 3P run in an isolated sandbox, so how do they see my PAC rules, and what happens if they can't?**

On macOS and Windows, the sandboxed shell (where task commands such as `curl` and `npm` execute) works from its own copy of the PAC (proxy auto-configuration) script. The app downloads that copy when the sandbox starts, from the address in the OS proxy settings, and the sandbox evaluates it per request.

If the shell has no copy, its commands connect directly, or through a proxy server that the OS proxy settings also name. Linux is different: no proxy settings reach the sandboxed shell there, and its commands connect directly.